**Q: New to Claude Tag here. There's a "Configure" link at the bottom of its Slack replies. What does it do, and am I allowed to touch it?**

Every Claude Tag reply in Slack ends with a footer. Outside Grid-shared channels, its Configure link opens a page for that channel. Anyone in the channel who is also in your Claude organization can adjust how Claude Tag behaves there.

The page has two levers: the `How Claude participates` choice, which works as the channel's volume knob, and `Channel instructions`, standing guidance read in every session there. If `Channel member edits` is set to `Block`, the page is read-only for members, though an assigned channel manager can still change both levers.